A solar installer wants an agent that plans jobs from the company's internal site-survey server and keeps its built-in tools, but never looks things up on the web. With Claude Managed Agents (beta) in Python, one creation call covers all of that.

The script opens a Model Context Protocol (MCP) session, `mcp_session`, and an `AsyncAnthropic()` client authenticated with the Claude API key. Here `to_custom_tool` is the developer's function that turns an MCP tool into a `custom` declaration.

```python
await mcp_session.initialize()
listed = await mcp_session.list_tools()
agent = await client.beta.agents.create(
    name="Internal tools agent",
    model="claude-opus-5-6",
    tools=[
        {
            "type": "agent_toolset_20260401",
            "configs": [
                {"name": "web_search", "enabled": False},
                {"name": "web_fetch", "enabled": False},
            ],
        },
        *[to_custom_tool(tool) for tool in listed.tools],
    ],
)
```

The `agent_toolset_20260401` entry retains the built-in toolset, and its `configs` switch off `web_search` and `web_fetch`. Custom tools default to `always_allow`, so each declaration needs its own `permission_policy`.